An events coordinator's assistant, Hannah, gets many kinds of Zoom notifications over one stream but cares about only a couple. She wants each kind routed to its own function and the rest skipped.

The example `ZoomWebSocketClient` in the partner-built Zoom plugin, part of Anthropic's knowledge-work-plugins repository, does this with a `Map` of handlers, created in the constructor as `this.handlers = new Map()`. A handler is a function stored under an event name:

```javascript
on(event, handler) {
  this.handlers.set(event, handler);
}
```

Inside `connect()`, every incoming message is parsed as JSON and looked up by name:

```javascript
this.ws.on('message', (data) => {
  const event = JSON.parse(data);
  const handler = this.handlers.get(event.event);
  if (handler) {
    handler(event.payload);
  }
});
```

The name comes from `event.event`, and the handler receives only `event.payload`. When no handler is registered for that name, the `if` check fails and the message is ignored.